**A vault credential of ours lists `*.example.com` in `allowed_hosts`. I believe that leaves out plain `example.com`. Do I have that right?**

Yes. In the `allowed_hosts` list of an Anthropic vault credential, the wildcard entry `*.example.com` matches any subdomain of `example.com` but does not match `example.com` itself. An ordinary entry matches the request host exactly, so the bare domain is covered by an entry of `example.com`.

The list names the destination hosts of the outbound requests that the credential's secret is substituted into. In the Anthropic Terraform provider (public beta), you can read it at `auth.environment_variable.networking.limited.allowed_hosts` on the `anthropic_beta_vault_credential` data source.